**Q: I already have a Claude Tag Bundle set up. Can Terraform read it?**

Yes. The Anthropic Terraform provider, whose source address is `anthropics/anthropic`, includes a data source named `anthropic_beta_claude_tag_bundle`. You give it a Bundle's identifier and it looks that Bundle up, so the rest of your configuration can read details such as its name and description. A Bundle is a named set of access that Claude can use in a Slack channel or Slack workspace.

```hcl
data "anthropic_beta_claude_tag_bundle" "example" {
  bundle_id = "capp_..."
}
```

Replace the placeholder with your real identifier. The provider is beta pre-release software, and Anthropic warns that breaking changes may require updates to your configuration.